A university lab technician, Hana, pushed a small profile meant to keep shared Macs on the university's inference provider. Students opened Claude Desktop and could still sign in to claude.ai. Her profile held one setting, `deploymentMode` with the value `3p`, and nothing else.

In Claude Desktop 4.16336.0 or later, `3p` makes the app use the connection that the managed source (here, her MDM profile) sets, such as an inference provider or bootstrap keys, which point the app to a server that delivers configuration. The sign-in screen then doesn't offer **Or sign in with Claude.ai**. When that same managed source has nothing to connect to, though, the app opens standard Claude Desktop, where users sign in to claude.ai. Hana's fix is to put the university's inference provider or bootstrap keys in the profile next to `deploymentMode`.